# Reply to a colleague: our BAA and Enterprise Frontier Safeguards

You asked whether our Business Associate Agreement (BAA) with Anthropic helps us adopt Enterprise Frontier Safeguards (EFS), the beta that provides Zero Data Retention (ZDR) on Claude's most capable models for eligible organizations. It does not help, and on two platforms it rules EFS out for now.

Start with the limit that applies everywhere. EFS is not a HIPAA-eligible service, and it is outside the BAA. Protected health information (PHI) must stay out of any workspace that uses EFS.

On Claude Platform, accepting the terms opens EFS only to organizations that process no PHI, with or without a BAA. Because we hold Legacy ZDR as well as the BAA, the right move is to use EFS in a new organization. Please do not confirm that our current organization is free of PHI. That applies to the Verification Portal and equally to conversations with our account team.

You also suggested going through a cloud provider. Amazon Bedrock grants EFS access through AWS, and Claude Models on Google Cloud (Google managed) grants it through the Anthropic account team. With a BAA, EFS is not currently available on either.

Your note about Claude Opus 5.6 needs care too. On both of those platforms, EFS might not write that model's data to the customer's bucket, and eligible customers can qualify for ZDR on Claude Opus 5.6 without a bucket. On Google Cloud (Google managed), even customers with a bucket should get the Anthropic account team's confirmation of ZDR for Claude Opus 5.6 before depending on it.